**Token limits of Claude Opus 5**

Claude Opus 5 (`claude-opus-5`) shipped on July 24, 2026, with two limits that matter when sizing a request. Its context window was 1M tokens, a figure that served as both the default and the maximum, and its output could run to 128k tokens. About a week later, on August 1, 2026, the Dreams research preview added Claude Opus 5 to its supported models.